Being able to check the original text matters whenever a protocol draft leans on regulatory references. Users drafting a clinical trial protocol with Claude get that ability by requesting a link and a quotation for the FDA guidance that Claude uses. Links and quotes cover only what Claude found, and relevant documents may have been overlooked, so a team should also look through FDA guidance on its own.